**Reading a results table before sharing it**

Imagine forty rows from an eval of a Claude application where one column shows an identical figure all the way down. A flat constant like that is almost never something the run really measured, and the same suspicion falls on an empty `usage`, a `latency_s` reading `0.0` or a `cost_usd` reading `$0.00`. Reporting should wait until every row has been scanned and each metric confirmed to exist and to look believable. The two qualities being checked are summed up as present and plausible.